The privacy-legal plugin in Anthropic's claude-for-legal repository keeps all matter data under one configuration directory. `CLAUDE.md` at the top holds the practice-level profile, each active matter has a folder named by its slug (its short identifier), and closed matters sit under `_archived`, where they are readable but not active. The paths are:

```
~/.claude/plugins/config/claude-for-legal/privacy-legal/CLAUDE.md
~/.claude/plugins/config/claude-for-legal/privacy-legal/matters/<slug>/
~/.claude/plugins/config/claude-for-legal/privacy-legal/matters/_archived/<slug>/
```